The shape of a Claude model string reveals the AWS service it was written for. A `us.` or `global.` inference profile prefix in front of `anthropic.claude-haiku-4-5-20251001-v1:0` belongs to Amazon Bedrock `bedrock-runtime`. The shorter `anthropic.claude-haiku-4-5` belongs to Amazon Bedrock `bedrock-mantle`. A bare `claude-haiku-4-5`, with nothing ahead of the model name, is the form that Claude Platform on AWS uses.